**Field reference: industry metrics and their formats in datapack-builder**

The datapack-builder skill, included in the investment-banking plugin of Anthropic's financial-services GitHub repository, builds Excel data packs of company financials and adapts the metrics it captures to the industry. Two of its adaptations are summarized here, with the formatting checks that govern them.

**Technology/SaaS metrics**
- ARR (Annual Recurring Revenue) and MRR, its monthly counterpart
- Customer count by cohort
- CAC (Customer Acquisition Cost) and LTV (Lifetime Value)
- Churn rate, both gross and net
- Net revenue retention
- Rule of 40, calculated as growth % plus EBITDA margin %
- Magic number, a measure of sales efficiency

ARR takes currency format, customer count is a number with no $, and rates are percentages.

**Manufacturing/Industrial metrics**
- Production capacity and capacity utilization %
- Units produced by product line
- Inventory turns
- Gross margin by product line
- Order backlog

Units and capacity are plain numbers without $, utilization is a percentage, and revenue and costs are currency.

**How formatting is verified**

Both sets of notes match the skill's format consistency checks, which run during quality control. Financial data must show $ signs and operational data must not, which explains why ARR has a dollar sign while customers and units do not. Percentages, whether churn or utilization, display as 15.0% and not 0.15. Negative financial numbers are placed in parentheses. Headers are bold and aligned left, numbers are aligned right, and years are kept in text format.